# Shift handoff: five open MCP tunnel items

Platform team notes for our Claude Enterprise MCP tunnels. Each item has a status and a next action.

**Staging cluster, setup failed.** The cause logged was `certificate signed by unknown authority`, which is a forward proxy matter. Next: follow the forward proxy page reached from "Choose what the forward proxy inspects", then take the failed setup case at **Continue the deployment**.

**Legacy install, chart mismatch.** Setup reported `this release runs chart 2.x, and this is chart 3.x` because the address contained `tunnel`, which is chart 3. We are staying on chart 2 for now. Next: use the address with `mcp-tunnel`, even though the install has another name, and remove `tunnel.connectTokenSecret` from the values. Moving to chart 3 later means "Upgrading from research preview" with a new `values.yaml`.

**Production tunnel, Limit of 2 certificates reached.** Nothing has been revoked. Revoking a certificate authority (CA) fails requests at once on any install still using it, until an Owner re-adds it or we replace it. Next: the Owner and the stack operator identify the unused certificate and revoke that one.

**Wiki connector, Token endpoint rejected in claude.ai.** The URL was neither under `tunnel.anthropic.com` nor on the origin of **Authorization endpoint**, the only forms accepted. Next: enter one of those.

**Tickets connector, `resource` fix not applied.** It uses a Tunnel OAuth configuration, so Claude saves the MCP server and authorization server metadata together (split metadata works the same way). The copy can't be cleared, though it doesn't affect the configured issuer and endpoints. One read is failing, so the copy can last up to 24 hours. With both reads succeeding, a sign-in rereads a copy older than 5 minutes. Next: wait.